Two agents share a codebase at a used-bicycle marketplace, and both are heavy on tokens. Counting shows different causes: the seller-help bot on the Claude API spends most of its tokens describing its tools, while the pricing agent is weighed down by the outputs of past lookups.

Claude Platform's fixes divide along the same line. For the seller-help bot, where tool definitions are the load, tool search brings definitions in on demand, and prompt caching lowers the price of definitions that repeat unchanged between requests. For the pricing agent, where `tool_result` blocks (tool outputs) are the load, programmatic tool calling runs a chain of calls as one script and keeps intermediate results out of the history, and context editing removes old results once they have served their purpose. The team picks per agent, based on where the tokens go.